An HR manager at an engineering firm must propose charities for the employee giving drive, and leadership wants a science and math theme. So far he has collected names from coworkers' suggestions in a chat thread.

The Benevity connector in Claude supports corporate giving research by drawing on Benevity's database of verified nonprofit organizations. Once the connector is set up (on Team and Enterprise plans, an organization owner adds it in Admin settings > Connectors), he can ask:

```
Find verified nonprofits focused on STEM education for workplace giving programs
```

Mission statements and program descriptions in the profiles help him build a shortlist. The connector is for research only, so donations are made on each nonprofit's own website.